**Loading a folder of documents into a LlamaIndex pipeline that uses Claude**

Before files can be indexed for retrieval-augmented generation (RAG), they must be read from disk into LlamaIndex. The load step of "RAG pipeline with LlamaIndex", a Python notebook published in the Claude Cookbook on March 1, 2024, passes a directory path rather than a single file name and stores the result in `documents`:

```python
from llama_index.core import SimpleDirectoryReader

documents = SimpleDirectoryReader("./data/paul_graham").load_data()
```

The reading is done by `SimpleDirectoryReader` from `llama_index.core`, through its `load_data()` method.